A real-estate listing generator ran smoothly until its Python dependencies were upgraded. Now its Claude API calls fail, and the suspicious part is a helper that does `import httpx` and hands an `httpx.Timeout` to the client.

The cause is that the `anthropic` Python SDK, from version 1.0 on, is built on `httpx2`. Objects from the `httpx` package, including `httpx.Timeout`, `httpx.Client`, transports and limits, are rejected or fail at request time. Code that imports the HTTP library itself should alias the new package:

```python
import httpx2 as httpx
import anthropic

client = anthropic.Anthropic(
    timeout=httpx.Timeout(60.0, read=5.0, write=10.0, connect=2.0),
)
```

With the alias, the name `httpx.Timeout` in the helper now refers to the `httpx2` class. For a timeout alone, writing `anthropic.Timeout` gives the same class and needs no HTTP import.